**Questions and answers: when a Claude API cost review recommends little or nothing**

*The review listed many possible levers but shortlisted two. Was it incomplete?*

Probably not. Most cost levers do not earn a place on any given Claude API workload. Each is sized by its savings ceiling, the most it could save, and the report should say where the list stops.

*What decides the cutoff?*

Validation is not free: each pass that exercises the model spends API money and engineering effort. A lever gets no eval cycle if its ceiling is a small fraction of the bill, or if its savings would not repay the runs and work needed to confirm them.

*Our shortlist came back empty. Did the review fail?*

No. On a small bill, "nothing here is worth changing" is a legitimate and successful finding, and it should be reported plainly.

*Couldn't we simply lower effort or switch to a cheaper model?*

That lever is sized like the others. Anthropic's published tradeoff curves, found on the Cost Optimization page, are applied to the largest concentrations of spend. The outcome is a range, because nobody knows the quality cost before an eval runs on the project. A cheaper model that fails a task still bills its tokens and then the retry, so the change is judged on cost per completed task.

*If a lever makes the list, is its figure what we will save?*

It is a number for planning. Only the measurements from validation runs on the project's own workload count as results.